**`read:org_audit` sounds like the broadest scope on our Claude Enterprise key, so I figured it includes allowlist edits. Wrong?**

Wrong: it's broader in what it reads, and it still only reads. Three scopes on an Enterprise Admin API key relate to the IP allowlist Admin API (beta). `read:ip_allowlist` allows reading the list. `read:org_audit` allows reading the list along with other organization data. `write:ip_allowlist` allows reading and replacing the list, and it's the only one of the three that permits a replacement.

For a tool that just displays your allowed ranges, `read:ip_allowlist` is the narrower fit, since `read:org_audit` exposes more than the list. For a tool that edits ranges, have your primary owner create a key with `write:ip_allowlist`.